Marcus works in his law school's consumer protection clinic. His client's matter raises several legal questions, but his supervising attorney has asked him to write up just one of them before their next meeting. He wants to know how to start the drafting tool and narrow it to that point.

In the legal-clinic plugin from Anthropic's anthropics/claude-for-legal repository, the `memo` skill builds an outline for a case analysis memo. It is started with this command:

```
/legal-clinic:memo
```

The command accepts an optional argument, shown in the skill's hint as `[optional: specific issue to focus]`. Marcus can add the issue he was assigned after the command so that the memo focuses on it. Because the argument is optional, he can also run the command with nothing after it.